**Reading `POST` routes as IAM verbs**

In the API of Claude Platform on AWS, the method `POST` does several jobs, and the path determines which AWS IAM action a request needs. Four resource families follow the same pattern: user profiles, workspaces, and the agents and sessions of Claude Managed Agents. The actions all live in the `aws-external-anthropic` namespace.

A `POST` to the collection creates a resource. Thus `POST /v1/user_profiles` needs `CreateUserProfile`, `POST /v1/organizations/workspaces` needs `CreateWorkspace`, `POST /v1/agents` needs `CreateAgent`, and `POST /v1/sessions` needs `CreateSession`.

A `POST` to a resource's ID modifies it. The matching actions are `UpdateUserProfile`, `UpdateWorkspace`, `UpdateAgent` and `UpdateSession`, each for `POST` on that family's `/{id}` path.

A `POST` to certain named suffixes has an action of its own. The `/{id}/archive` suffix maps to `ArchiveWorkspace`, `ArchiveAgent` and `ArchiveSession`. For user profiles, `POST /v1/user_profiles/{id}/enrollment_url` maps to `CreateUserProfileEnrollmentUrl`.

Reads are equally regular. A `GET` on the collection needs `ListUserProfiles`, `ListWorkspaces`, `ListAgents` or `ListSessions`, and a `GET` on `/{id}` needs `GetUserProfile`, `GetWorkspace`, `GetAgent` or `GetSession`. `GetAgent` extends to `GET /v1/agents/{id}/versions` as well. Deleting uses the `DELETE` method: `DeleteUserProfile` for `DELETE /v1/user_profiles/{id}` and `DeleteSession` for `DELETE /v1/sessions/{id}`.

The families differ in how CloudTrail classifies them. Workspace actions are Management events, the class for control-plane operations. The user profile, agent and session actions are Data events, the class for high-volume, data-plane operations.